Enterprise Frontier Safeguards (EFS) could be offered by a company to its own customers under a Claude Platform beta announced on December 17, 2026. The beta label applied to offering EFS. Two conditions limited it: the company making the offer had to be approved, and the customers receiving it had to be eligible.